**Our eval runner doesn't produce `trajectory/scores.tsv`. Did we miss a step? And is it different with the lite report?**

Nothing is missing: the runner isn't supposed to write it. In the `/claude-api hillclimb` working directory, the report builder derives `trajectory/scores.tsv` from the `results.jsonl` files of each round, and the full and lite builders do so identically. Since it is computed from the results, it can't drift away from them.

The file is a cross-round view of your eval. Each case gets one row, each round gets one column, and a cell holds that case's mean score on the primary metric for that round. Build the report and the file is generated from the results on disk.